On Monday morning a junior acquisitions associate finds leads on four properties, each in a different form. One broker sent a full sales package, another forwarded a two-paragraph email, a third shared only a link to the property's site, and the last attached two financial files. He needs each one set up in Radix.

The `create-deal-from-docs` skill in the Radix Underwriting plugin for Claude is meant for this. It creates a Radix deal and fills it in from whatever the user provides about a property. The accepted starting points are an offering memorandum (OM), a flyer, a broker teaser or email, a property website, or just a rent roll and/or T12.

A full OM is therefore not required. The associate gives Claude the package for the first property, the email for the second, the website for the third, and the rent roll and T12 for the fourth.